An operations analyst has a Cowork task in Claude Desktop scheduled to compile a shipment digest each morning. He opens his laptop just as it is due, the VPN has not reconnected yet, and the task cannot get through. He set a phone alarm to remind himself to start it again by hand.

Cowork handles this case itself. Claude Desktop v1.46388.1, released 2026-09-04, added automatic re-runs for a scheduled task that could not reach the model at all, for example right after the computer wakes behind a VPN. The re-runs come after 5, 15, and 30 minutes. If his VPN connects within that span, a later attempt can reach the model. The condition is specific: the re-runs apply to a task that could not reach the model at all.